# How to send a first message to Claude from Rust

The Anthropic SDK for Rust gives Rust applications access to the Claude API. It is published on crates.io as the `anthropic` crate, and Anthropic has developed and maintained it since version 0.1.0. The SDK is in public beta.

**Step 1: Check the toolchain.** You need Rust 1.94.1 or later. The default TLS library, which handles encrypted connections, needs a C compiler. The default HTTP client needs a tokio runtime, which is what runs the asynchronous code.

**Step 2: Add the crate.** Run this command in your Cargo project:

```sh
cargo add anthropic
```

**Step 3: Provide the API key.** Put your key in the `ANTHROPIC_API_KEY` environment variable. The constructor `Client::from_env()` reads it from there, so the key does not appear in the program text.

**Step 4: Write the program.** The entry point is an async function marked `#[tokio::main]` that returns `anthropic::Result<()>`, which lets the `?` operator pass errors upward.

```rust
use anthropic::{
    Client,
    types::messages::{MessageCreateParams, MessageParam, Model},
};

#[tokio::main]
async fn main() -> anthropic::Result<()> {
    let client = Client::from_env()?; // reads ANTHROPIC_API_KEY

    let params = MessageCreateParams::new(
        Model::ClaudeOpus5_6,
        [MessageParam::user("Hello, Claude")],
        1024,
    );
    let message = client.messages().create(params).await?;
    println!("{}", message.text());
    Ok(())
}
```

**Step 5: Run it.** The program creates a client, builds a request for the model `Model::ClaudeOpus5_6` with one user message, waits for the Claude API to answer, and prints the text of the reply.